**No error, no warning, and my custom field is missing from a DELETE call. Bug?**

*The same trick with an undocumented parameter works when I POST. TypeScript SDK for the Claude API.*

This is how the Anthropic TypeScript SDK behaves. Extra parameters usually travel in the query of a `GET` or the body of a `POST`, but the SDK silently discards them on `DELETE` requests. It does the same on calls that have no query or body parameters of their own, `client.messages.batches.retrieve()` being one.

For such calls, put the value in the `query` or `body` request option, passed as the last argument:

```typescript
client.messages.batches.retrieve(id, {}, { query: { baz: "value" } });
```

Both options replace rather than merge, so repeat any query parameters or body fields that the call still needs.